**Forum thread: "Does the agent identity key have to be a file on my cluster?"**

*Question.* I run self-hosted Claude Managed Agents on Kubernetes and want the server to sign tokens that name each agent for our MCP gateway. I have generated `agent-identity/signing-key.pem`. How does the server get it, and are there alternatives to a file?

*Accepted answer.* For the file route, load the key into a secret in the `cma-server` namespace:

```bash
kubectl -n cma-server create secret generic cma-agent-identity --from-file=agent-identity/signing-key.pem
```

In the server chart's values file, give `server.agentIdentity.secretName` the value `cma-agent-identity`. The settings file then points `key_file` at the key and describes the gateway:

```yaml
agent_identity:
  issuer: https://agents.example.com
  key_file: /run/cma-server/agent-identity/signing-key.pem
  direct:
    audiences:
      - audience: https://mcp-gateway.example.com
        urls:
          - https://mcp-gateway.example.com
```

Every item under `audiences` is one receiver. `audience` names it with an `https://` URL, and `urls` holds the URL prefixes of the MCP servers that may be sent a token for it. Add the gateway's hostname to `mcp.allowed_hostnames` too.

Two settings keep the private key out of files altogether. `key_secret` relies on your secret manager, while `kms_key` relies on AWS KMS or Google Cloud KMS.

*Follow-up.* A colleague told me to finish with `docker compose up -d`. Does that apply?

*Reply.* That command belongs to the Docker Compose stack, where it is run from the Compose file's directory in place of a restart. On Kubernetes you follow the procedure for applying a change to the settings file. The same procedure covers any change limited to the settings or key files.